**Briefing: how Claude has changed daily work at the Garvan Institute**

*Background.* The Garvan Institute of Medical Research, an Australian biomedical research institute with expertise in genomics, immunology and cancer, has adopted Claude across its research and operations. The views below come from Anthropic's customer Q&A with its senior scientists.

*Scope of the change.* Chief Scientific Officer Professor Sarah Kummerfeld said Claude was changing how the institute thinks about its work. The effect ran from the most basic tasks up to large-scale analyses that people previously would not have been able to do themselves. Staff who were already technical had become much more efficient, she said, and could consider problems at a higher level "rather than getting down in the weeds."

*Students.* A PhD student typically does all the work and writes every line of code, which takes a long time. According to Kummerfeld, Garvan's students were "essentially becoming managers" of a team of AI agents. She linked this to greater productivity, high-level thinking, closer engagement with the science, and hypothesis generation of a kind that was not possible before.

*A senior researcher.* Professor Daniel MacArthur reported a personal change: "Claude Code has completely transformed the way that I work as a scientist and as a leader." His uses of Claude Code included building new data visualization portals, making sense of complex data sets, learning new topics, and bringing information together to make better decisions.

*Headcount.* Anthropic raised the common concern that AI will shrink research teams. Kummerfeld answered, "I don't see our workforce shrinking." Her expectation was that the nature of the work would change, with agents handling menial tasks and those roles shifting into much more high-level thinking roles.